A contractor is scoping a Model Context Protocol (MCP) server for a property-management firm that wants its tenant-onboarding procedure available to AI clients. To save time, he plans to build only a way of listing procedures and to skip looking one up individually.

That plan would break the rules of the MCP Skills extension. Once a server declares `io.modelcontextprotocol/skills` in `server/discover`, it MUST implement both `skills/list`, which lets clients discover available skills, and `skills/get`, which retrieves one skill entry by URI. The skill files themselves, meaning `SKILL.md` and any supporting files, are served through `resources/read`.

His estimate should cover all three: the two skill methods plus resource reads for the files. The order of events matters for testing as well. Clients issue `skills/list` and `skills/get` only after they have observed the server's declaration of the extension.